Short of GPU time, a computational biology postdoc wonders whether scoring candidate binders with one structure-prediction program would be enough, since that program gives every kept design a high mark.

The Binder Gauntlet guide, in Anthropic's anthropics/life-sciences repository, sets a higher bar in its summary of the skill's `rubric.md`. Every kept design in a good run passed at least two predictors and a pose-agreement check, which tests whether the programs agree on the pose. The reason given is that a panel screened on one predictor inherits that predictor's blind spots.

The report should show the numbers per design and per predictor. In `designs.csv`, the postdoc can find a `<predictor>_interface_confidence` column for each predictor and a `pose_agreement` column, which holds DockQ between the design model and each predictor's refold, or their mean.